On Claude Academy, "Building effective human-agent teams (beta)" closes with one quiz, titled "Course quiz" and shown as quiz 1 of 1. Its listed length is 4 minutes. The quiz follows the lesson "Some practical ways to get started", and the item that comes next in this beta course is the completion badge.